Omar, who administers build servers, wrote "never delete directories recursively" in his agent's prompt. He wants code to check each command instead of relying on a written instruction.

Deterministic logic on tool calls, such as auditing, blocking, or transforming them, is the job of hooks in the Claude Agent SDK. There are two routes, and they run side by side: callbacks passed through the `hooks` parameter, or shell scripts loaded via `settingSources`. This Python example uses both:

```python
from claude_agent_sdk import ClaudeAgentOptions, HookMatcher

async def audit_bash(input_data, tool_use_id, context):
    command = input_data.get("tool_input", {}).get("command", "")
    if "rm -rf" in command:
        return {
            "hookSpecificOutput": {
                "hookEventName": "PreToolUse",
                "permissionDecision": "deny",
                "permissionDecisionReason": "Destructive command blocked",
            }
        }
    return {}

options = ClaudeAgentOptions(
    setting_sources=["project"],  # Loads hooks from .claude/settings.json
    hooks={"PreToolUse": [HookMatcher(matcher="Bash", hooks=[audit_bash])]},
)
```

The callback denies commands containing `rm -rf` and gives Claude the reason. Other commands go through the normal permission flow.